Someone who wants Claude to help locate business-to-business prospects based on hiring signals, enrich the contact records for those prospects, and see a personalized campaign in preview can look to the Claude marketplace. The plugin whose listing claims those three abilities is called Enginy, and its page is found at claude.com/marketplace/plugins/enginy.